Marisol maintains a small open-source charting library and does all her work in a browser-based editor. She never runs Claude Code on her laptop, yet she wants Claude to answer questions and push fixes when contributors ask in pull requests.

The Claude Code GitHub Action, which runs Claude Code inside a repository's workflows, can be configured by hand without the `/install-github-app` command. Manual setup suits people who don't run Claude Code locally, and it requires admin access to the repository. Marisol follows three steps:

1. Install the Claude GitHub App from github.com/apps/claude to her repository.
2. Add an authentication secret to the repository.
3. Copy a workflow file into the `.github/workflows/` directory.

Once those pieces are in place, she confirms everything works by opening an issue or pull request and writing a comment that tags `@claude`.